**`attendees`, `start` and `end`: array and timestamp arguments for a Claude tool**

`attendees`, `start` and `end` are fields of `create_calendar_event`, a sample Claude API tool, and they show two common JSON Schema shapes inside an `input_schema`. `attendees` is an array whose `items` are strings with `"format": "email"`. `start` and `end` are each a string with `"format": "date-time"`, which marks them as timestamps.

```python
"start": {"type": "string", "format": "date-time"},
"end": {"type": "string", "format": "date-time"},
"attendees": {
    "type": "array",
    "items": {"type": "string", "format": "email"},
},
```

These lines belong under `properties` in the tool's schema.